`setTranslationLanguage()` controls translation of live transcriptions in the Zoom Video SDK for Web, and its effect depends on the argument. Given a `LiveTranscriptionLanguage` value from `@zoom/videosdk`, such as `Spanish`, it translates transcriptions into that language. Called with no argument, it disables translation. The Zoom plugin's transcription guide awaits both forms on the transcription client returned by `client.getLiveTranscriptionClient()`.

```javascript
// Translate transcriptions to another language
await transcriptionClient.setTranslationLanguage(
  LiveTranscriptionLanguage.Spanish
);

// Disable translation
await transcriptionClient.setTranslationLanguage(); // No argument
```